Mean change from baseline in systolic blood pressure counts as continuous, as does any mean change or score change. The proportion of participants achieving treatment success counts as binary, alongside success rates and response rates. Survival and time to progression count as time-to-event, a type that is possible though uncommon for a Phase 2/3 primary endpoint, according to the skill that defines this scheme. That three-way classification of primary endpoints belongs to Step 4 of the clinical-trial-protocol skill in Anthropic's anthropics/healthcare repository.